**The EFS review role, prefix by prefix**

Review files for Enterprise Frontier Safeguards (EFS) on Claude Platform occupy four prefixes of a customer-held Amazon S3 bucket. The Terraform setup file governs Anthropic's access to them with the review role's policy, `anthropic-efs-review-<bucket_name>`. Permissions differ by prefix and by source identity, the purpose name attached to a role session.

| Prefix | Write | Read and `s3:ListBucket` | List and delete versions |
|---|---|---|---|
| `review-cases/*` | Yes, SSE-KMS naming the bucket's key | Yes | Removal identity |
| `review-responses/*` | No | Yes | No |
| `review-summaries/*` | New objects only | No | Removal identity |
| `review-notices/*` | New objects only | No | Removal identity |

Cases and summaries are written under different rules. `ReviewWritesCasesNamingTheKey` demands `aws:kms` encryption and the key's ARN, but it doesn't require `If-None-Match`. `ReviewCreatesSummariesAndNotices` demands the same encryption settings and adds the header:

```hcl
Null            = { "s3:if-none-match" = "false" }
StringNotEquals = { "aws:SourceIdentity" = "anthropic-efs-review-removal" }
```

Because `If-None-Match` must be present, the role can create a summary or notice but cannot write over an existing one.

Responses are read-only from the role's side. No statement lets it put or delete anything under `review-responses/*`.

The second line of the snippet shows how removal is kept apart. Every S3 write, read and `s3:ListBucket` statement in the policy excludes `anthropic-efs-review-removal` this way. That identity instead gets `s3:ListBucketVersions` and `s3:DeleteObjectVersion` for cases, summaries and notices.